Groups in Claude Enterprise tie members to custom roles, and an administrator may prefer to maintain both groups and members with a program instead of by hand. Claude calls this area User management. It is carried out with the Admin API, the same API that manages members, workspaces and Developer API keys in a Claude Console organization. For the Claude Enterprise side, the managed objects are members and groups.